A Gmail attachment or a Google Drive download can be saved by Claude in Claude Desktop on 3P although an administrator left file downloads turned off. These files arrive inside a tool's result, so `mcpFileDownloadsEnabled` being off doesn't stop them, and the user gets no separate question about the file. An administrator who wants to control them changes the permission of the tool that returns them, choosing `ask` or `blocked`. That per-tool permission is written in `toolPolicy` on the managed MCP server's entry.